**Q: My understanding is that a Zoom RTMS service should throw away media packets that belong to a session that isn't active. Have I got that right?**

Yes. In its check on media subscription and gating, the Zoom plugin's RTMS 5-Minute Preflight Runbook (anthropics/knowledge-work-plugins) says media packets for inactive sessions should be rejected or ignored. It pairs that with two other requirements: the media types you request should match your processing path, and the service should expose a pipeline status endpoint for observability. The stated purpose is to avoid silently handling packets when the RTMS lifecycle is not active. The runbook's own probes query such a status endpoint at `GET /api/pipeline/status` to see the active session count.